**Q: My manager wants to see how our Claude support bot did on the eval we built with the claude-api skill's build-eval workflow. I was going to attach the JSONL file. Good idea?**

Send `.claude/hillclimb/<flow>/report.html` instead, where `<flow>` is your eval flow's name. That HTML report is the workflow's deliverable. The per-case detail lives there, and every row links to its transcript, so your manager can go from a score to the conversation behind it. `results.jsonl` is the raw JSON and an implementation detail. Pair the report path with a one-line headline such as "baseline scores X on N cases", and open the report yourself first to catch rendering bugs.